**Which Anthropic headers go on a request to fetch a dream from the Claude API?**

`GET /v1/dreams/{dream_id}`, the endpoint that retrieves a dream (an asynchronous memory-store reorganization job), lists three headers, each optional: `anthropic-version` (a string), `anthropic-beta` (an array of beta values) and `anthropic-workspace-id` (a string). The reference examples send these two values on every platform shown:

```bash
-H 'anthropic-version: 2026-10-21' \
-H 'anthropic-beta: dreaming-2026-04-21'
```

The `anthropic-workspace-id` header appears in the Claude Platform on AWS example. Authentication comes on top of these, for instance `Authorization: Bearer $ANTHROPIC_API_KEY` against `api.anthropic.com`. The Dreams API is in research preview and its request shapes may change without a deprecation period.